When a request that worked on Claude Haiku 4.5 comes back from Claude Haiku 5.5 with status 400, four questions are worth asking of the Messages API payload. Does it still turn on thinking with a token budget? Does the conversation close on an assistant turn for the model to continue? Is the older computer use tool declared? Is a beta header for fine-grained tool streaming sent next to a toolset? A yes points, in that order, to `thinking: {"type": "enabled", "budget_tokens": N}`, an assistant prefill, `computer_20250124`, or `fine-grained-tool-streaming-2025-05-14` combined with a toolset entry. Each one is rejected by Claude Haiku 5.5.